**Session went idle. Is its transcript gone?**

*My handler got `session.status_idled`. Should I assume the conversation has been wiped from Anthropic's side?*

Assume it is still there. That webhook event means the agent is awaiting input, such as a tool permission approval or a new user message. A session in Claude Managed Agents (beta) is a stateful resource, and its transcript persists until you delete it yourself.

The data handling status to know alongside this: Managed Agents, including webhooks, is not eligible for zero data retention (ZDR). Self-hosted Managed Agents under Legacy ZDR is the only exception. If you want a transcript removed, deleting it is a step you have to take.